Game developer Ines asked Claude Code to fix a typo on a published page of level statistics. She expected Claude to call its `Edit` tool on the project file first. Instead, the publish prompt said `Also makes 1 edit to that file on disk.`, and she wondered where the edit step had gone.

She was looking at a one-step update to a Claude Code artifact, the live web page that Claude Code publishes to claude.ai on Pro, Max, Ultra, Team, and Enterprise plans. In a one-step update, Claude makes a small change to the artifact's file as part of the publish itself, with no `Edit` or `Write` call. When Ines approves that prompt, Claude Code publishes the page and then writes the change to her file. Setting `CLAUDE_CODE_ARTIFACT_PUBLISH_EDITS` to `0` and relaunching Claude Code turns one-step updates off.